Traces from the Claude add-in for Office are flowing into Dmitri's dashboard tool, yet the usage panels he built on counters stay empty. He has restarted his metrics pipeline twice and is starting to suspect a firewall rule.

Nothing is broken. Office agents do not send metrics to a custom OpenTelemetry collector, because the `office_agent.*` counter namespace routes to Anthropic only. A custom collector, whether it belongs to a Claude Enterprise organization or to a direct-provider deployment on Amazon Bedrock, Google Vertex AI, or a gateway, receives trace data.

The signals Dmitri wants are still within reach. Every counter increment also appears as a span event on the active span, the trace record open at that moment. He can rebuild his panels on those span events in the traces instead of waiting for `office_agent.*` metrics that his collector won't receive.